**Q: On my Mac, `mkdir /workspace` fails when I try to set up a Claude Managed Agents self-hosted worker. I thought the worker had to use that path?**

It doesn't have to. `/workspace` is the path for Linux hosts. The macOS root volume is read-only, which is why `mkdir` can't create it. Point the `ant` CLI worker, the process that runs tool calls for your self-hosted sandbox (beta), at a folder in your home directory:

```bash
mkdir -p ~/workspace
ant beta:worker poll --workdir ~/workspace
```

One more step applies if the agent uses skills: add the directory's full path to the agent's system prompt. Running `echo ~/workspace` prints that full path.